While preparing to tie a Google Cloud project to her company's main Anthropic organization, an engineer on a newsroom archive search tool notices something. The same project is already used by another of the company's Anthropic organizations, the one behind Claude Models on Google Cloud (Anthropic managed).

That is a reason to stop and contact the Anthropic account team before linking the cloud account in the Verification Portal. Four situations call for that conversation first:

- The account already has zero data retention (ZDR) or a data retention exemption.
- You offer end customers ZDR. Plan how to separate eligible traffic before linking anything.
- Another of your Anthropic organizations uses the account, such as the one behind Claude Models on Google Cloud (Anthropic managed) or Claude Platform on AWS.
- The account is an AWS GovCloud (US) account or its associated standard account.

A link can't be undone without Anthropic's help.